**Risk assessment in `/vendor-review`**

In the Operations plugin from Anthropic's anthropics/knowledge-work-plugins repository, the `/vendor-review` skill assesses five kinds of vendor risk as part of its evaluation framework:

- the vendor's financial stability
- its security and compliance posture
- concentration risk, meaning dependency on a single vendor
- contract lock-in and exit terms
- business continuity and disaster recovery

This assessment sits alongside the framework's cost analysis and performance metrics.